**What is Anthropic's "EFS"? I saw it mentioned and have no idea what it does.**

EFS stands for Enterprise Frontier Safeguards, which Anthropic announced as a public beta on November 23, 2026. Its job is to detect sophisticated misuse of Claude while remaining compatible with zero data retention (ZDR). Zero data retention here means that neither Anthropic nor any cloud provider retains the enterprise's data. EFS therefore adds detection of sophisticated misuse without requiring the enterprise to give up ZDR.